Asking for organization activity with `starting_date=2026-09-01` and `ending_date=2026-09-08` covers seven days, September 1 through September 7, because the start day is counted and the end day is not. The daily entries arrive oldest first in the `data` array as `BetaAnalyticsSingleDayActivitySummary` objects. This is how Get Activity Summaries behaves, the beta Claude API endpoint at `GET /v1/organizations/analytics/summaries` that Claude Enterprise organizations call with a `read:analytics` API key.